The credential-level `allowed_hosts` list, found at `networking.allowed_hosts` on a Claude Managed Agents `environment_variable` vault credential, is a rule about secret use. It determines which requests use the secret and grants no network access. Reachability is decided separately by the session's environment, which must either have `unrestricted` networking or list the host in its own `allowed_hosts`. Both layers are required: when the domain is missing from either one, the secret-substituted request fails.